Whichever model your Messages API code calls today, a move to Claude Opus 5.6 begins with an availability check: does your platform offer the model? If it does, the update reaches beyond your own request code. An SDK, a framework, or a gateway that has to recognize the new model needs updating too. The ID to set is `claude-opus-5-6`.